Spend figures on Claude Models on Google Cloud (Anthropic managed) can't come from a legacy cost report, because that platform doesn't have one. What it offers is the usage and cost analytics endpoints (beta) and the legacy usage report at `GET /v1/organizations/usage_report/messages`. A reporting job sends these requests to the organization-level base URL, authenticated with Google Cloud credentials. Among the predefined roles, exactly one carries the required permissions: `roles/claude.admin`.